A grant-writing assistant on Claude Opus 4.1 uses a home-made guard for oversized jobs. When the source material plus the requested output is too large, the API returns a 400 error, and the app catches it and trims the material. On Claude Opus 5.6, the guard stops firing for many of those jobs.

The two models check size differently. Without the `model-context-window-exceeded-2025-08-26` beta header, Claude Opus 4.1 returns a 400 error when input plus `max_tokens` exceeds the context window. Claude Opus 5.6 accepts the request if the input fits, even when adding `max_tokens` would go past the window.

The signal now arrives in the response. When output from Claude Opus 5.6 fills the window, `stop_reason` is `model_context_window_exceeded`. The developer should check for that value on Messages API responses and can trigger the trimming logic from it.